**Q: Could someone show the smallest Python script that sends Claude a message and prints the answer only if it finished on its own?**

Check for `end_turn`, the most common Messages API stop reason, which signals natural completion. Then walk through the content blocks and print those of type `text`. With the Anthropic Python SDK:

```python
import anthropic

client = anthropic.Anthropic()

response = client.messages.create(
    model="claude-opus-5-6",
    max_tokens=1024,
    messages=[{"role": "user", "content": "Hello!"}],
)
if response.stop_reason == "end_turn":
    for block in response.content:
        if block.type == "text":
            print(block.text)
```

This script has one limitation. If you later adopt async tools, Claude can end its turn while a call that you answered with `status: "running"` is unfinished, and this pattern doesn't wait for that call.